A Claude Managed Agents session (beta) can go idle because it hit its budget or because the agent gave up on an error. A client loop that tracks dynamic workflow runs keeps waiting in both situations, since its only exit at an idle is `end_turn` while no run remains open. Your own code has to cover them. Put that logic in the `session.status_idle` branch, in Python or TypeScript, and test `event.stop_reason.type` for `budget_reached` (the budget) and `retries_exhausted` (the error).